Moving a single-model workload toward lower cost or toward higher intelligence takes a different set of controls than trimming waste does. On Claude Platform, a developer can pick another model, change the effort level, retry failed tasks at a higher setting, set budgets and caps, or use an elapsed-time clock. Together these are the single-model levers for trading cost against intelligence.